**Pointing `image.registry` at images you built**

`image.registry` is the `cma-sandboxes` Helm chart setting to change after you build custom images for Claude Managed Agents (beta) sandboxes on Kubernetes, for example to add Python. Before setting it, build both images from the repository at the release's tag. Push them as `cma-dispatcher` and `cma-sandbox`, each tagged with the chart's version. For chart version 0.1.2, the tag is `0.1.2`. Pinned image digests must be replaced with the digests of your builds.